**Q: Can I tell Claude when *not* to load a skill? Mine shows up for unrelated queries.**

You can, by adding what Anthropic's "The Complete Guide to Building Skills for Claude" calls negative triggers to the skill's description. A negative trigger states a case the skill should not be used for. It is one of the guide's fixes for a skill that loads for unrelated queries, illustrated with this `description` field:

```
description: Advanced data analysis for CSV files. Use for statistical modeling, regression, clustering. Do NOT use for simple data exploration (use data-viz skill instead).
```

The example first lists the intended work: advanced analysis of CSV files, covering statistical modeling, regression and clustering. Its last sentence then rules out simple data exploration and names the data-viz skill as the one to use for that.